**Citations in Claude: showing where an answer came from**

An application can hand Claude a document and ask questions about it, yet the person reading the answer sees only the reply. To that reader, the response appears to come from Claude's memory or training data. Nothing signals that it rests on specific documents the developer supplied, and the reader has no way to verify it.

Citations, a feature that developers can use with Claude on Google Cloud's Vertex AI, address this gap. A citation is a record that ties a part of Claude's response to the exact source material used to generate it. With these records, an application can show users precisely where in the provided documents Claude found its information, which adds trust and transparency to the product.

The feature changes what the application receives. Once citations are enabled on a document, the response is more complex: simple text gives way to structured content that carries citation information. Code that displays the answer therefore has to handle that structure.

Four situations make citations essential:

1. Users need to verify that the information is accurate.
2. The application works with sensitive or important documents.
3. Openness about sources is what builds trust in the application.
4. Users might want to read the original source material themselves.

Consider a study assistant that answers questions from a PDF about the Earth. A student who doubts a statement has nowhere to look when the answer arrives without citations. When citations are on, the assistant can point to the passage behind the statement, and the student can check it against the original.